**Do we need to go through an Anthropic account executive to use Claude Opus 4.7 on Amazon Bedrock, and are we limited to `us-east-1`?**

Neither applies after April 16, 2026. Those conditions belonged to the April 7, 2026 research preview. On April 16, Claude in Amazon Bedrock opened to all Amazon Bedrock customers, and Claude Opus 4.7 and Claude Haiku 4.5 became available self-serve from the Bedrock console.

Access ran through the Messages API endpoint at this path:

```
/anthropic/v1/messages
```

Coverage at that release was 27 AWS regions, with both global and regional endpoints. Claude Opus 4.7 and Claude Haiku 4.5 were the two models named for self-serve access in that announcement.